# Team Conventions for Writing Agent Definitions

These rules cover requests to Claude Managed Agents on Amazon Bedrock (beta). A *toolset* has a default policy in `default_config.permission_policy` (Java, PHP: `defaultConfig.permissionPolicy`; C#, Go: `DefaultConfig.PermissionPolicy`). Its `configs` (C#, Go: `Configs`) *entries* adjust single tools.

**Rule 1: Settle approval in the create request.** If a person must approve a toolset's calls, the new agent gets `{"type": "always_ask"}` on the toolset's default and on every entry that names another policy.

**Rule 2: Build updates from a fresh read.** An update replaces the agent's `tools` (C#, Go: `Tools`). Start from what the agent has now and send everything that should survive.

**Rule 3: Never trim an entry that disables a tool.** Leave that entry out and the tool can become enabled.

**Rule 4: Know what each entry will be saved as.**

| In the request, the entry is… | Result |
| --- | --- |
| Present with no policy | Saved with the toolset's policy from that request |
| Read earlier and sent back | Keeps its policy, even if the toolset's policy changed |
| Absent | Dropped; the tool follows the toolset's settings, including whether it's enabled |

The middle row matters alongside rule 2: resending preserves old policies, and an entry's policy overrides its toolset's, so edit each entry that should now ask.

**Rule 5: Keep versions in coordinator lists.** A coordinator lists other agents, and an update replaces that list. Send every agent, and resend `version` (C#, Go: `Version`) for each one that should stay on its current version. Without `version`, the entry moves to that agent's latest version.